**An introductory sentence that invalidates a sampling message**

Adding a lead-in line ahead of tool output breaks a Model Context Protocol (MCP) sampling message. This one is invalid because a text block sits beside the tool result:

```json
{
  "role": "user",
  "content": [
    { "type": "text", "text": "Here are the results:" },
    {
      "type": "tool_result",
      "toolUseId": "call_123",
      "content": [{ "type": "text", "text": "Result data" }]
    }
  ]
}
```

Several outputs may share a message, provided every array element is a `tool_result` with its own `toolUseId`, for example `call_123` and `call_456`. MCP version 2026-07-28 deprecated sampling, the feature for requesting LLM generations via the client. It SHOULD NOT be adopted in new code, and existing code SHOULD move to direct provider API integration.